**Q: I'm the IT admin for our company's Claude account. Is there any way to see how people are actually using Cowork across the organization, ideally in our own observability tooling?**

Yes. Cowork monitoring exports events through OpenTelemetry (OTel), using the OTel logs/events protocol, to a collector that your organization operates. The exported events give you visibility into user prompts, model responses, API requests, tool usage, and errors. The feature is offered on Team and Enterprise plans. Bear in mind that visibility into an event is separate from receiving its text: whether events carry content such as prompt or response text, beyond metadata, depends on your content capture settings.